**Comparison: Handling a Fired Detection With and Without Artemis**

A detection fires when a security system flags activity as suspicious. Anthropic's case study of Artemis, a security platform built on Claude, describes two ways that the alert can then be handled.

| | Traditional workflow | Artemis |
|---|---|---|
| Who investigates | The work is manual. | Claude-powered investigation agents take over. |
| Typical steps | IP addresses are copied into threat intelligence tools, cloud logs are pulled, and disconnected systems are cross-referenced. | Agents formulate hypotheses, query across log sources and correlate signals. |
| Time at one enterprise customer | The team averaged two hours per investigation. | The same cases took less than five minutes. |
| Share of alerts examined, per CEO Shachar Hirshberg | A fraction were triaged. | Every alert is investigated. |

On the traditional side, the case study notes that most alerts turn out to be benign, after the hours of work they set off.

On the Artemis side, reports carry severity assessments and clear chains of reasoning. At the enterprise customer in the table, the output consisted of structured, evidence-cited reports and response actions. Each investigation has domain expertise for the log type encoded into it, including Okta, AWS CloudTrail, Entra ID and Crowdstrike, regardless of which analyst is on shift.

Hirshberg, who co-founded Artemis, described the effect this way: "The investigation backlog for our customers didn't shrink. It disappeared." In his account, customers had been hoping that the alerts they skipped were benign, and each alert now gets the same analytical rigor. He added that Artemis protects itself with its own platform.